`model` and `anthropic_version` mark the two main places where a request to Claude Models on Google Cloud (Google managed) departs from an otherwise nearly identical Messages API request. In cURL, `model` is omitted from the body since the endpoint URL names the model. `anthropic_version` goes in the body instead of a header, with the value `vertex-2023-10-16` or API version `2026-10-21`.

```json
{
  "anthropic_version": "vertex-2023-10-16",
  "max_tokens": 1024,
  "messages": [{"role": "user", "content": "Summarize this paragraph."}]
}
```